**`configs` versus `tool_configs`, plus `file_policy`**

`configs` and `tool_configs` have similar names and different jobs in the beta browser and computer toolsets of Claude's Python and TypeScript SDKs. `configs` determines which members, the individual tools in the toolset, are enabled. `tool_configs`, spelled `toolConfigs` in TypeScript, fills in fields of the toolset's `tools` entry, `cache_control` being one example. A third option, `file_policy` (`filePolicy`), exists on the browser class alone and defines upload roots and download path exposure.